Picture one AWS account that hosts both a data analysis tool for employees and a chat product for the public. That mix is something to sort out before linking in Anthropic's Verification Portal, and the same applies to a Google Cloud project or an Azure subscription. The employee tool counts as internal use, the public product counts as customer use, and the two should sit in separate cloud accounts.